**Our busiest workspace needs more throughput than our org limit allows. Can't I just set a huge workspace override through the Claude API? I tried a big number and it was accepted.**

Acceptance doesn't mean you got more capacity. The Set Workspace Rate Limits endpoint (`POST /v1/organizations/workspaces/{workspace_id}/rate_limits/{rate_limit_id}`, in the beta organization API) stores a value that is above the organization's own limit, but the organization limit still applies. Whichever of the two is lower gets enforced.

With a workspace value higher than the organization's, the organization limit remains the one that binds. A workspace override can hold a workspace below the organization limit, but it cannot lift the workspace past it.